While refactoring on a personal branch with Claude Code, you may want Claude to hold on to some architectural decisions without changing what it does for your teammates. The project CLAUDE.md is the wrong spot, since that guidance file is checked into the repo and shared with everyone on the team. What fits is a file that git ignores, that belongs just to you, and that applies to this single repository. That file is the local CLAUDE.md, which Claude loads at launch together with the other CLAUDE.md files.